**Q: So if I tell Claude "go ahead and file these bills" in the Small Business plugin, that also schedules the payments, right?**

No. The ap-processor skill in Anthropic's Small Business plugin treats approval to code and file bills and approval to pay them as two different decisions. In its words, an owner who agreed to file bills "has not agreed to move USD 22,000." Claude is told to stage the bills as unpaid, separately report which are due or discountable that week, and ask before building a payment run:

```
19 bills staged in QuickBooks, USD 41,208, all as unpaid.
Separately: 11 of them are due or discountable this week, USD 22,140.
Want me to build that payment run?
```

According to the skill, getting this wrong once ends the trust relationship that makes the rest of the plugin useful.